**Surely the cheaper Claude models have smaller windows and older knowledge. What do I give up across Opus 5.6, Sonnet 5.6 and Haiku 5.5?**

Window size stays the same: all three offer 1M tokens of context, 128K tokens of maximum output, and a `medium` default for the effort parameter on the Claude API.

| Model | Input / output per million tokens | Thinking | Knowledge cutoff |
| :---- | :---- | :---- | :---- |
| Claude Opus 5.6 | $4 / $20 | Adaptive (always on) | October 2026 |
| Claude Sonnet 5.6 | $2 / $10 | Adaptive (always on) | October 2026 |
| Claude Haiku 5.5 | From $0.10 / $0.50 | Adaptive | June 2026 |

Sonnet 5.6 is half the price of Opus 5.6 with the same cutoff. Haiku 5.5 has the earlier cutoff, and its prices are starting figures.